# Code review: a subagent monitor for Claude Managed Agents

This Python helper watches one subagent's thread (its isolated event stream) in a Claude Managed Agents multiagent session, a beta feature, and then reports what the session cost.

```python
threads_api = client.beta.sessions.threads

for event in threads_api.events.stream(thread_id, session_id=session_id):
    if event.type == "session.status_idle":
        break

costs = [t.usage.list_cost for t in threads_api.list(session_id)]
print("add these for the session total:", costs)
```

**The call itself is right.** `events.stream(thread_id, session_id=...)` maps to `GET /v1/sessions/{sid}/threads/{tid}/stream`. To list the thread's events instead of streaming them, `events.list(thread_id, session_id=...)` maps to `GET /v1/sessions/{sid}/threads/{tid}/events`.

**The exit condition names the wrong event.** A loop that drains a per-thread stream should break on `session.thread_status_idle`. The session-level state answers a different question, because it aggregates all threads: as long as any thread is `running`, `session.status` is `running`, even when the watched subagent has stopped.

**The stop reason is ignored.** Idle does not always mean finished. The thread event has a `stop_reason` of the same shape as the one on `session.status_idle`, and it deserves the same check. A value of `budget_reached`, for example, means that the thread paused at the session's shared budget.

```python
for event in threads_api.events.stream(thread_id, session_id=session_id):
    if event.type == "session.thread_status_idle":
        stop_reason = event.stop_reason
        break
```

**The cost total will be off.** Adding the threads' `usage.list_cost` values does not give the session total. The session figure also covers session running time, and each figure is rounded on its own. Report the session-level `usage.list_cost`, which is the authoritative number. The comprehension has a second flaw: `usage` is optional on a thread, so `t.usage.list_cost` cannot be read unconditionally.